The goal at a restaurant point-of-sale vendor is simple: an agent should clone the menu-sync repository, fix failing tests, and send the fix back on a branch. The developer has a working token and wonders what else the new server needs.

On a self-hosted Claude Managed Agents server, Git access starts closed, and two settings open it.

1. `git.allowed_hostnames` (`CMA_GIT__ALLOWED_HOSTNAMES`) lists the Git hosts that a session's repositories can be on. While it is unset, the server accepts no repositories.
2. `git.allowed_push_refs` (`CMA_GIT__ALLOWED_PUSH_REFS`) lists the branches that agents can push to, each under `refs/heads/`. While it is unset, agents can't push.

Neither has a default. Listing only the host gives the agent a repository that it can't push to. The vendor needs both in the YAML settings file, which is `compose.config.yaml` under Docker Compose or the `server.config` Helm value on Kubernetes, followed by a restart of the servers.